An auction house's cataloging agent has paused before renaming a folder of lot photos. The specialist agrees to the change, and the developer's Python service now has to pass that yes along. She has been hunting for a dedicated approve method.

In Claude Managed Agents (beta), the answer travels as an event sent to the session. With the Python SDK, pass the session ID and a `user.tool_confirmation` event that names the paused call's tool-use event ID:

```python
client.beta.sessions.events.send(
    "sesn_011CZkZAtmR3yMPDzynEDxu7",
    events=[
        {
            "type": "user.tool_confirmation",
            "tool_use_id": "sevt_011CZkZbMpR8aS3Wtv5Yq2Ln",
            "result": "allow",
        },
    ],
)
```

A refusal goes through the same `client.beta.sessions.events.send` method, with `"result": "deny"` and a `"deny_message"` explaining why. Either form is valid only for a call whose `evaluated_permission` is `"ask"`; for other events the API returns a 400 error.